**Q: I'm on free Claude and keep hitting the cap halfway through my afternoon work. How do I get more?**

Upgrade to a paid plan. Anthropic has several paid Claude subscriptions, and they offer more usage than the free plan along with additional features. They're listed on the Plans & Pricing page at claude.com/pricing.

The cap you're running into is probably the free plan's session-based usage limit, which resets every five hours, although Anthropic may impose other types of usage limits too. The number of messages you can send on the free plan also varies with demand. You can wait for the reset, but the way to increase your usage limits is a paid subscription.